A shift lead approved a fix half an hour ago, failed card payments have not dropped, and she is deciding whether to keep waiting. The Escalation section of the fictional card-declines triage reference in Anthropic's `anthropics/oncall-kit` repository gives each fix an expected time window; in its sample data, failover takes ~15 min and a rule rollback ~10 min. When a window is blown, the reference says "the classification is wrong," and the response is to re-run the first checks (scope, upstream status, timeline, decline reasons) with the previously ruled-out branches back in. Under that approach she would stop waiting and reopen causes she had dismissed. The same section ties page severity to a sustained decline-rate breach as defined in `ONCALL.md`. The windows belong to a made-up web shop.